**Keeping template and house style across several processes**

A finance team documenting more than one process this cycle will want its house style and its template for the risk and control matrix (RCM) to carry over each time. For one process, giving Claude Cowork access to a single working folder is the usual setup. For several, the way to keep both attached is to go up a level and create a project from the parent Controls folder.